Lena leads identity engineering at a software vendor. Her team is about to invent its own token layout and key-lookup convention for services that call Model Context Protocol (MCP) servers with no user present, and she wants to know which standards work to watch first.

The MCP proposal SEP-1046, created on 2025-07-23, recommended JWT Assertions (RFC 7523) for the OAuth client credentials flow and intentionally left extensibility for future profiles. It named two drafts. WIMSE Headless JWT Authentication was named for specifying the JWT contents. Client ID Metadata was named for specifying the JWKS URI, which is used to validate the client's JWT. SEP-1046 did not itself define either profile, pending their maturity. Lena's team can track those two documents and consult the current MCP specification and changelog, since the Final proposal omits later protocol changes.